Two config files for a pet-adoption site's profile writer were authored by different people. One is for spiffe-helper, the sidecar that fetches the JWT-SVID (SPIRE's signed identity token) for a given audience. The other is the Anthropic federation rule that lets the service call the Claude API through Workload Identity Federation. The developer reviewing both needs to know which values must line up.

The audience must. The rule's `match.audience` is matched against the JWT-SVID's `aud` claim, so it should be exactly what spiffe-helper requests. Using `https://api.anthropic.com` on both sides looks like this:

```text
jwt_svids = [{
    jwt_audience       = "https://api.anthropic.com"
    jwt_svid_file_name = "token"
}]
```

```json
"match": {
  "subject_prefix": "spiffe://prod.example.com/ns/inference/sa/worker",
  "audience": "https://api.anthropic.com"
}
```

A workload that fetches the JWT-SVID in its own code requests that same audience. The `subject_prefix` beside it is checked against a different claim, `sub`, which carries the SPIFFE ID.